To decide whose files to rescue, an operator at a trail-mapping app needs a table that matches each sandbox to its session and its age. The app runs self-hosted Claude Managed Agents on Kubernetes, and a database restore puts the `/workspace` files of sessions created since the backup at risk.

A single `kubectl` query produces the table. Put the environment's namespace after `-n`:

```bash
kubectl -n cma get sandboxclaims -o 'custom-columns=NAME:.metadata.name,SESSION:.metadata.labels.anthropic\.com/session-id,SANDBOX:.status.sandbox.name,CREATED:.metadata.creationTimestamp'
```

`SESSION` comes from the `anthropic.com/session-id` label and `CREATED` from the creation timestamp. The `SANDBOX` column holds the name to use when copying files.

Google Kubernetes Engine (GKE) differs in two ways. Write `sandboxes` in place of `sandboxclaims`, and take the sandbox name from the `NAME` column.